An engineering manager has noticed that reviews on his team tend to catch style problems while slow code, missing tests and outdated docs slip through. He wonders which areas a Claude-driven review might be split into. The `review-pr` command in the GitHub repository anthropics/claude-code-action, stored at `.claude/commands/review-pr.md`, shows one division. It tells Claude to perform a comprehensive code review using subagents, meaning separate reviewing agents, for key areas, and it names five of them:

```
- code-quality-reviewer
- performance-reviewer
- test-coverage-reviewer
- documentation-accuracy-reviewer
- security-code-reviewer
```

The names point to code quality, performance, test coverage, the accuracy of documentation, and security. Each of the three gaps he noticed matches one entry: performance-reviewer, test-coverage-reviewer and documentation-accuracy-reviewer.